Picking a workspace for a Claude Tag bundle switches its Amplitude connector on there and in all channels beneath it, and an admin can pick a particular channel instead. Either way, the selection is made by clicking **Add place**, choosing the location under **Where**, and clicking **Add**, and the places are saved with **Save changes**. A bundle is the container that holds the connector, and these controls sit on its page under **Where it applies**.